# Worked Example: Sizing a Raw Video Buffer for a 1920×1080 Zoom Frame

A developer using the Zoom Meeting SDK on Windows wants to process raw video at 1920×1080. The troubleshooting guide in the Zoom plugin for Claude covers both getting the frames and reading them.

**Getting frames to arrive.** If `onRawDataFrameReceived()` never fires, or `onRawDataStatusChanged()` fires without any frames following, the guide lists five items to confirm:
1. `StartRawRecording()` was called after joining the meeting.
2. The stream was subscribed with `Subscribe(userId, Raw_Video_On)`.
3. The `IZoomSDKRendererDelegate` interface is implemented correctly.
4. The raw data helper was created with `CreateRawdataRenderer()`.
5. The renderer delegate was set with `setRawDataResolution(...)` and `subscribe(...)`.

**Computing the size.** Frames use YUV420, also called I420, rather than RGB. The buffer holds three planes, named Y, U and V.

- Y plane: `width * height`, so 1920 * 1080 = 2,073,600 bytes.
- U plane: `(width/2) * (height/2)`, so 960 * 540 = 518,400 bytes.
- V plane: the same formula, another 518,400 bytes.

The sum is 3,110,400 bytes, matching the shortcut `width * height * 1.5`. In memory the Y plane comes first, then U, then V.

**The mistake to avoid.** Code that assumes `width * height * 3` would expect twice as many bytes as the frame holds. The guide lists that size mix-up among the things to check when video looks corrupted or has the wrong size or color. Its checklist also asks whether rotation is handled correctly for 0°, 90°, 180° and 270°.